Skill and plugin security scanning on the Claude Enterprise plan excludes plugins from Anthropic and partner catalogs. While scanning is on, the **Inventory** tab in **Organization settings** marks those plugins **Not scanned**. MCP (Model Context Protocol) servers aren't scanned either; for the skills of MCP servers, the Claude Code docs have a topic called Security scanning for MCP skills.